**I'm new to this. I want to publish to the MCP Registry under my own domain, but editing DNS records is a pain for me. Is there another way to prove I own it?**

Yes, HTTP authentication. The official MCP Registry (in preview) offers two domain-based methods. DNS authentication depends on a TXT record, while HTTP authentication depends on a file that you host on your domain at `/.well-known/mcp-registry-auth`. For `example.com`, that URL is `https://example.com/.well-known/mcp-registry-auth`.

Because both methods are domain-based, the naming rule is the same: the server name in `server.json` must have the form `com.example.*/*`, where `com.example` is your domain in reverse-DNS form. The Registry fetches the file from its own infrastructure, so it has to be reachable from there, not just from your machine.